Automatic caching, a prompt caching mode of the Claude Messages API, manages the cache breakpoint on the developer's behalf. The breakpoint is the point up to which a prompt is cached. The system sets it on the last cacheable block, caches all content up to and including that block, and advances it as a conversation gets longer. A single top-level `cache_control` field enables the mode, which is best for multi-turn conversations where the growing message history should be cached automatically.